**Updating a backend's prompts without editing them by hand**

A backend service sends its own requests to the Claude API, which makes it the kind of application that the Claude Opus 5.6 prompt patterns are written for. Its developer wants the patterns applied only to behaviors the developer confirms. This line does that:

```text
/claude-api update my prompts for claude-opus-5-6 using https://platform.claude.com/docs/en/build-with-claude/prompt-engineering/prompting-claude-opus-5-6. Only fix behavior that I confirm.
```

The line is run in Claude Code, a tool that composes its own prompts and requests and so needs none of the patterns pasted into it.